`nohup` and `screen` are two ways to run the Accounting Email Listener as a background service. The listener is a Python Gmail script in the email-agent demo of anthropics/claude-agent-sdk-demos. With `nohup`, its output is written to `listener.log`:

```bash
nohup python accounting_email_listener.py > listener.log 2>&1 &
```

With `screen`, the script runs in a session named `email-listener`, which is detached by pressing Ctrl+A and then D:

```bash
screen -S email-listener
python accounting_email_listener.py
```